Samuel mentors newcomers to open source. One of them received a hostile comment while contributing to a plugin project, and another thinks she has spotted a security weakness in the same codebase. Both ask him where to turn.

The project is anthropics/claude-tag-plugins, the GitHub repository of plugins that connect @claude to common SaaS services, and its CONTRIBUTING.md treats the two matters separately. For behavior, the project follows the Contributor Covenant Code of Conduct, and the enforcement contact is opensource@anthropic.com. For reporting security issues, it points to the repository's SECURITY.md file.

Samuel gives the first newcomer the address opensource@anthropic.com for the conduct concern. He tells the second to open SECURITY.md in the repository, since that is where the project directs people who want to report a security issue.